**Claude just wrote my launch-design-process skill and I saved it. I assume it's ready for the real thing?**

Test it once before you use it on a new launch. A skill is a saved set of steps that Claude can repeat, and you already have a design from the original chat to measure it against. Start a new chat in your brand project, the Claude project that holds your brand files and instructions. Name the same launch you designed the first time, type `/launch-design-process`, and let Claude produce the design. Then compare the two designs, the new one and the original you were happy with. After that single test, you can move on to naming your next launch.